Which address goes in which field? A developer on an orchestra's sheet-music lending agent has an IP-allowlisted login server, has already added an `auth` proxy route, and must now tell clients where each OAuth endpoint lives.

For split-endpoint OAuth with MCP tunnels on Claude Platform (research preview), the authorization server's `/.well-known/oauth-authorization-server` response should keep one endpoint on the existing allowlisted host and move the rest to the tunnel:

```json
{
  "issuer": "https://auth.<tunnel-domain>",
  "authorization_endpoint": "https://<your-allowlisted-host>/authorize",
  "token_endpoint": "https://auth.<tunnel-domain>/token",
  "registration_endpoint": "https://auth.<tunnel-domain>/register",
  "code_challenge_methods_supported": ["S256"]
}
```

The division follows who makes each call. A musician's browser visits `/authorize`, so `authorization_endpoint` stays on the hostname the allowlist covers. Anthropic's back end calls `/token` and `/register`, so those two fields and `issuer` use the tunnel's `auth` host. `S256` is listed as the supported code challenge method.